To nest a subagent, Bash or Monitor task under the subagent that started it, a TypeScript Agent SDK app needs the launcher's `task_id`, which v0.3.292 and later supply on `task_started` messages. Expect no value for tasks launched by the main thread, by a teammate or by an agent inside a workflow, or for tasks whose parent Claude Code has stopped tracking. An ID the app doesn't know counts as having no parent, since the launcher may be a foreground or finished task. The field is `parent_task_id` on `SDKTaskStartedMessage`.

```typescript
const children = new Map<string, string[]>();

if (message.type === "system" && message.subtype === "task_started") {
  children.set(message.task_id, []);
  if (message.parent_task_id) {
    children.get(message.parent_task_id)?.push(message.task_id);
  }
}
```